**Matching effort to each turn's difficulty**

When only some turns in a Claude API conversation are hard, running all of them at high effort adds waiting. A faster design defaults to low effort and steps up only where care is needed. The application needs a way to identify those turns, for example by task type or with a classifier, and the time gained varies with how many turns are hard, which is why it should be measured on real conversations. The step-up uses per-message effort, a beta system-message form for Claude 5.5 models with adaptive thinking, unavailable with Haiku 5.5's thinking off or Sonnet 5.5's `between_tools`.